Where an infringement triage memo is saved depends on two conditions: whether matter workspaces are enabled and whether a matter is active. When both hold, the destination is:

```
~/.claude/plugins/config/claude-for-legal/ip-legal/matters/<matter-slug>/outputs/infringe-<mode>-<subject-slug>-YYYY-MM-DD.md
```

If either condition fails, Claude uses this location instead and surfaces the path:

```
~/.claude/plugins/config/claude-for-legal/ip-legal/outputs/infringe-<mode>-<subject-slug>-YYYY-MM-DD.md
```

These two paths are set by `/infringement-triage`, a skill of the ip-legal (IP Counsel) plugin in Anthropic's claude-for-legal repository on GitHub.